**Request trace: four turns with the Claude API advisor tool (beta)**

In this trace, a travel-planning app uses the advisor tool, a server-side tool through which the request's model (the executor) consults a second model (the advisor). The app uses the Python SDK.

*Turn 1.* The app calls `client.beta.messages.create(...)` with the advisor in `tools` and `betas=["advisor-tool-2026-03-01"]`. A raw HTTP client would send the header `anthropic-beta: advisor-tool-2026-03-01` instead. The response contains an `advisor_tool_result` block, and the app stores everything it received:

```python
messages.append({"role": "assistant", "content": response.content})
```

Nothing is filtered out, so the advisor block travels back in `messages` with the next request.

*Turn 2.* The response ends with `pause_turn` while an advisor call is under way. That call is now pending, which is also its state when there is `tool_use` in the same turn.

*Turn 3.* The app continues with the advisor still in `tools`. Leaving it out at this point would return a 400 because of the pending call.

*Turn 4.* No call is pending, and the app drops the advisor from `tools` but keeps sending the beta. The old `advisor_tool_result` blocks are accepted because the header is present, and the executor has no way to consult the advisor on this turn.

Turn 4 carries one remaining risk. Removing the tool invalidates the thinking blocks already in the history, and where the history-editing check is enforced the request returns a 400. It is enforced for every account on Claude Opus 5.6, Claude Sonnet 5.6, Claude Fable 5.2 and Claude Mythos 5.2. There, turn 4 and every later request need `thinking.block_binding.prefix_mismatch_behavior` set to `"drop_block"` (beta `thinking-binding-controls-2026-08-01`).